An app on the Zoom Video SDK for Web can find out whether live transcription is on, which language the captions use and what the translation settings are with a single call. The answers come back as the fields `isLiveTranscriptionEnabled`, `captionLanguage` and `translatedSetting` of one object. As the transcription guide in the Zoom plugin for Claude shows, that object is the return value of `getLiveTranscriptionStatus()` on the transcription client.

```javascript
const transcriptionClient = client.getLiveTranscriptionClient();
const status = transcriptionClient.getLiveTranscriptionStatus();

console.log('Transcription enabled:', status.isLiveTranscriptionEnabled);
```